The `packages` field in the `config` of a Claude Managed Agents (beta) cloud environment installs packages into the sandbox before the agent uses it. Each key names a package manager, and the managers run in alphabetical order: apt, cargo, gem, go, npm, pip. In this Python example, npm therefore runs before pip even though `pip` is written first.

```python
environment = client.beta.environments.create(
    name="data-analysis",
    config={
        "type": "cloud",
        "packages": {
            "pip": ["pandas", "numpy", "scikit-learn"],
            "npm": ["express"],
        },
        "networking": {"type": "limited", "allow_package_managers": True},
    },
)
```